**Why a Slack digest might leave out tracker state**

A project digest from Claude in Slack that reflects only what people wrote in the channel, with nothing from Linear, Jira or Asana, is what a channel without a tracker link produces. Channel history is the sole input in that case. Getting tracker state into the digest calls for an issue-tracking connection on the channel. Claude Tag treats that connection as optional for project tracking, so a team can run digests with or without it.